**Claude Mythos 5.2 in AWS GovCloud (US)**

Claude Mythos 5.2 was one of three Claude models named in an Anthropic article dated November 30, 2026, alongside Opus 5.5 and Sonnet 5.5. The article announced that these models were available in AWS GovCloud (US) for cyber defense, work that included finding and fixing hidden vulnerabilities. Access came with a condition: it applied to U.S. public sector security teams that had been verified.